The on-demand Anthropic webinar "Claude Code Advanced Patterns" describes where teams are placing Claude Code in their CI pipelines. Among the uses it covers are automated review of pull requests (PRs) and the generation of tests. It also looks at the patterns teams use so that regressions are caught before a human sees them.